**Budgeting question. If a Claude API latency result needs three eval passes, is that three on top of the removal tests and the final re-run?**

It's three in total. In a measured latency search, each of the two results and the baseline (your current setup) should have three full passes, meaning passes over the whole eval less any tasks set aside. The final re-run supplies one of them. A pass used for removing kept changes one at a time also counts, and it counts for every configuration that ran in it. Since the removal tests share passes with the result, and the baseline is in every pass, those runs add to both tallies. A result short of three is reported as provisional.